Enterprise Frontier Safeguards (EFS) is meant for your organization's internal use. The exception for this beta, on Claude Platform on AWS, is a company that Anthropic approves to offer EFS to its customers. Offering it changes the rules for Access Transparency, the record of Anthropic personnel access to covered data. The different rules hold only in the organization that carries your customers' traffic.